Claude Fable 5.2 reads `thinking` blocks from Claude Mythos 5.2, and Claude Mythos 5.2 reads them back. Both also read blocks produced by:

- Claude Fable 5.1, Claude Mythos 5.1, Claude Fable 5 and Claude Mythos 5
- Claude Opus 5.5 and Claude Opus 5
- Claude Sonnet 5.5 and Claude Haiku 5.5
- earlier Opus, Sonnet and Haiku models

Moving a conversation from any of these onto either model is an upgrade, so the earlier reasoning is kept, on every platform that offers both models involved.